**I'm new to CAD and keep seeing the word "driving" in the Claude for Manufacturing design-space-explore docs. What makes a parameter a driving one?**

A parameter is driving when other geometry in the model depends on it. The design-space-explore skill in Anthropic's Claude for Manufacturing plugin describes a parametric CAD model as one built from dimensions that other geometry relies on. Its example is `wall_thickness`: change it from 3mm to 4mm, and every feature defined relative to it regenerates automatically. Fillets, ribs and mounting bosses are the features it names. The skill's parametric check, which runs before variants are generated, exists to confirm that each parameter an engineer wants to vary really behaves this way.